**Which parts of a production agent will I still have to write if I base it on the Python async tool loop for the Claude Messages API?**

Async tools let your application answer a slow call with `status: "running"` and send the outcome later. The sample Python loop, based on the docs tutorial "Build an async tool loop", omits five things for brevity:

1. Progress updates from calls that are still running.
2. User messages after the first one.
3. Recovery from failed requests once the SDK's own retries don't help.
4. The cases for server tools, the MCP connector and programmatic tool calling.
5. The `thinking` and `fallbacks` parameters.

Treat the list as a checklist and add the items that your application needs.